# Session notes: attaching a Cloud KMS key to a new Claude Platform workspace

An Organization Admin kept these notes while putting a Google Cloud KMS key to use as a customer-managed encryption key (CMEK).

**14:00.** I have one workspace to configure, so I'm working by hand in the Claude Console. The Admin API is the option on Claude Platform if we ever script adding and attaching. Our sister team on Claude Models on Google Cloud (Anthropic managed) can follow these same Console steps.

**14:05.** A colleague pointed me to the Data and privacy page under **Organization settings** in claude.ai. That page is where Claude Enterprise keeps **Encryption keys**. For Claude Platform, the section is on the Console's Data retention page.

**14:08.** The section was missing until I selected **Organization** in the dropdown menu at the top. I added the key, and **Verify** returned **Connected**.

**14:15.** I switched the dropdown menu to the workspace and found no **Encryption key** setting. Our organization has legacy zero data retention (Legacy ZDR), so I had to select **Standard data retention** to make it appear.

**14:20.** I double-checked the workspace and key, since the attachment is permanent. I selected the key under **Encryption key** and clicked **Save**. Legacy ZDR adds a click after **Save**: **Accept** on the data retention terms. The attach step also has a checkbox confirming I've read the CMEK documentation, followed by **Confirm**.

**14:22.** **Workspace settings updated.** appeared.

**Follow-up.** Anthropic's calls to the key show in our cloud provider's audit log once the key takes effect, so I'll check Cloud Logging then. Our Cloud KMS Data Access audit logs, which are off by default, are already enabled.